Kwame has been estimating when Claude Code will compact his conversations by noting token counts in a scratch file. There is a direct way to find out. In the session, he runs the command with no value:

```text
/autocompact
```

Claude Code then shows the session's auto-compact window, meaning how full the context can get before the conversation is compacted. Two cautions apply. In a resumed conversation, he should wait for a reply from Claude before checking. He should also check again after switching to a newer model. The default window, `auto`, is tuned per model and is 400K on current native 1M models such as Opus 4.7 and later and Sonnet 5 and later, but Anthropic continues to evaluate `auto` for future models and can set a different window.